**Q: We issue 2-minute access tokens, and our authorization server gets a grant from Claude Tag on every single API call. Why isn't it caching?**

Two minutes falls below the caching range. Claude Tag caches the access token from a connected authorization server only when the response's `expires_in` is between 5 minutes and 1 day, inclusive. A value outside that range, short or long, or no `expires_in` at all, makes Claude exchange a new token on every request to your APIs.

Within the range, Claude reuses a cached token until about 5 minutes before it expires. Tokens shorter than 10 minutes follow a different rule: they're reused until half their lifetime has passed. Since `expires_in` is in seconds, the range is 300 to 86400.